A school librarian wants a list of the most borrowed books. Some days she needs the top handful and other days several hundred, and she likes to flip between highest first and lowest first.

Two recommendations in the data-explorer template of the Playground plugin for Claude Code cover this. The template shapes playgrounds about data queries and similar topics, and a playground is a single HTML file where controls drive a live preview and a copyable prompt.

For limit/offset, the template recommends a slider, and its example is a result count of 1–500. For ordering by column, it recommends a dropdown plus an ASC/DESC toggle, which switches between ascending and descending order.

In a query builder made this way, she would pick the column to sort on from the dropdown, set the toggle to DESC to see the highest values first, and drag the slider to the number of results she wants.